**What is the Claude Corps Cohort 2 host webinar, and who is it for?**

"Claude Corps Cohort 2: How to Become a Host Organization" is a webinar, available on demand, for organizations that applied to host Claude Corps fellows. Anthropic, CodePath and Social Finance present it together. They walk applicants through four areas: the Cohort 2 timeline, the revised intake interview process, how selection and matching work, and what the agreements and grants involve. The featured speakers are Christian McIntire (Customer Success at Anthropic), Chris Coleman (Chief Product Officer, CodePath) and Jake Edwards (Managing Director, Impact Investments, Social Finance). The invitation told applicants that a lot had changed since they applied.